**Worked example: three grading passes on a cited research brief**

The Claude Cookbook's Outcomes example, published May 3, 2026, ran a writer agent and an independent grader agent in Claude Managed Agents (beta). The artifact was a brief on EV fast-charging economics, graded on seven coverage items plus citation checks. The notebook's model setting defaults to `claude-sonnet-5-5`. The trace below comes from the original run, and another run will likely differ.

The writer's activity was measured from `agent.tool_use` events in the Anthropic Python SDK stream, where `ev.name` names the tool and `ev.input` holds its input:

```python
if ev.type == "agent.tool_use":
    if ev.name in ("web_search", "web_fetch"):
        n_search += 1
    if ev.name == "write" and ev.input["file_path"].endswith("brief.md"):
        last_len = len(ev.input["content"])
```

| Pass | Searches and fetches | Coverage | Verdict |
|---|---|---|---|
| 0 | 18 | 5 of 7 | `needs_revision` |
| 1 | 6 | 6 of 7 | `needs_revision` |
| 2 | 7 | 7 of 7 | `satisfied` |

On pass 0, demand charges had no dollars-per-kW figure, and EVgo's net loss was cited to a news article. The writer added $20/kW and turned to sec.gov.

On pass 1, the new citation was an 8-K Exhibit 99.1, an earnings press release as filed. The rubric required a 10-K or 10-Q, so the grader rejected it. Had the rubric not separated those document types, the loop would have stopped there, one pass early, with a worse brief.

On pass 2, the writer cited EVgo's 10-K and the grader cleared everything, with 6 of 6 citations verified. The run took 12m 56s.

In both rejected drafts, all six citations were already live, matched their quotes and supported their claims. The failures concerned quantification and source type.